`<name>@inline`, when it appears in a Claude Code plugin dependency error, identifies the copy of a dependency loaded with `--plugin-dir`. You can see it after disabling that local copy while the dependency isn't yet installed from its marketplace. At the next plugin load, Claude Code disables the plugin that relies on it and reports an error that ends:

```text
is disabled — enable it or remove the dependency
```